Too many threads, too much time, another server limit, or a broken rule can each end a Claude Managed Agents (beta) workflow run, and each has its own code. Exceeding the server's lifetime thread limit yields `thread_limit_error`, and outliving the run's lifetime yields `timeout_error`. Crossing one of the server's other workflow limits after the start yields `unknown_error`, while violating a workflow rule that isn't a limit yields `program_error`; those two each follow a `workflow_run.error` event. The code is found in the ended run's `result.error.type`.